**If our daily Security posture comparison on the Compliance API comes back clean, we can assume our SIEM has every attestation event, correct?**

A clean result doesn't prove that. The daily check compares activities stored from the Activity Feed with the endpoint's current results, and it cannot find a missing activity for an attestation that the response leaves out on an automatic control. In that situation the response either gives no sign that the attestation exists, or shows only the `status` `failed`. That `failed` looks like the status the automatic check gives, so the comparison has nothing that points to the absent activity.